**Questions about the network edge of the Anthropic SDKs**

*Can I swap out the component that sends requests over HTTP?*

Yes, at the moment you create the SDK client, in any SDK other than Ruby. The setting has a different name in each language. Python calls it `http_client`, TypeScript `fetch` and C# `HttpClient`. Go uses `option.WithHTTPClient()`, Java uses `ClientOptions.builder().httpClient()`, and PHP takes `requestOptions: ['transporter' => $httpClient]`.

*What does a Ruby application have instead?*

Replacing the HTTP client at creation is not offered in the Ruby SDK. What `Anthropic::Client.new` does accept is a `proxy` option.

*I have middleware that annotates requests. Will my own HTTP client cut it out?*

It will not. Middleware is your code that the SDK runs before the HTTP client sends a request and after the HTTP client receives the response. That arrangement survives a replacement: all registered middleware finishes its "before" code, and then the request arrives at the HTTP client, custom or not.

*Should logging live in middleware or in a custom HTTP client?*

Logging, custom retries and request annotation are the cross-cutting concerns that middleware is meant for. Since the two mechanisms coexist, supplying an HTTP client gives you no reason to move that code.

*My application uses Managed Agents. Does middleware observe everything the agent sends?*

Its view is narrower than that. Middleware runs on the calls that your SDK client makes to the Managed Agents API. The agent also makes model calls inside its own loop, and those are invisible to your middleware. A logging middleware shows what your client asked of the Managed Agents API, with no entries for the agent's internal model calls.